# What the `details` object carries in IP allowlist errors

Errors from the Replace IP Allowlist endpoint of the Claude API's beta organization API (POST `/v1/organizations/ip_allowlist`) have an `error_code` string and a typed `details` object. Some of these objects add data about the failure, and others only restate the code.

Take an organization whose IP allowlist is set by Anthropic. An attempt to replace that list returns HTTP status 403 with `error_code: "ip_allowlist_changes_disabled"`, because no one but Anthropic support can change it. The accompanying `details` is a `BetaIPAllowlistChangesDisabledErrorDetails` object, and its whole content is one field:

```json
{"error_code": "ip_allowlist_changes_disabled"}
```

Two more errors follow the same one-field pattern. For `ip_allowlist_busy`, `details` has the type `BetaIPAllowlistBusyErrorDetails`. For `ip_allowlist_version_mismatch`, the type is `BetaIPAllowlistVersionMismatchErrorDetails`. Neither object contains anything besides `error_code`, set to the same value as the error's own code.

Several HTTP 400 errors from this endpoint say more. `BetaIPAllowlistWouldLockOutErrorDetails` adds `current_ip`, the address the request came from. `BetaIPAllowlistTooManyRangesErrorDetails` adds `max_ranges`, the most ranges the list can hold. `BetaIPAllowlistDuplicateRangeErrorDetails` adds `ip_range`, the normalized network.

With the three one-field errors, a client has no further field to inspect and acts on the code. When that code is `ip_allowlist_changes_disabled`, Anthropic support is the only party able to alter the list.